A plugin version can list new sites, and an admin accepts them for the organization so Claude is able to reach them. That acceptance is visible in the compliance feed returned by `GET /v1/compliance/activities`. The entry states the number of sites opened in `opened_site_count` and points to the accepted version through `plugin_version_id`, alongside `plugin_id` and `marketplace_id`. If an earlier version's sites had already been accepted, `previous_plugin_version_id` names that version; otherwise the field is left unset. Look for the type `claude_plugin_listed_web_request_sites_accepted`.